**What exactly is a "target" of a Claude Tag Bundle? Is that just another word for anywhere it's attached?**

It's narrower. A Bundle is a named set of access, such as connectors and repositories, and its targets are its attachments to Slack channels and workspaces. This Python call to the Claude Tag API (beta, Claude Enterprise organizations only) lists them:

```python
import anthropic

client = anthropic.Anthropic()

targets = client.beta.organization.claude_tag.bundles.targets.list(
    "capp_011CZkZjLP1cWxj5EtMmdgbq"
)

for target in targets:
    print(f"{target.id}: {target.type}")
```

The types that print are `slack_channel` and `slack_workspace`. A Bundle can also be attached to other things, for example your Slack defaults (the organization-wide values set in claude.ai) or a rule that covers many channels. Those attachments aren't targets and the call doesn't show them. Look for them in claude.ai.